A build engineer once wrote a script that watches for Claude's to-do tool by name and posts progress to a dashboard. The dashboard has gone quiet, and he sees unfamiliar tool names in his Claude Code sessions.

In sessions that have task-tracking tools, Claude Code provides the Task tools by default: `TaskCreate`, `TaskUpdate`, `TaskGet`, and `TaskList`. His script expects `TodoWrite`, the legacy tool. The environment variable `CLAUDE_CODE_ENABLE_TASKS` selects between the two, and `0` gives him `TodoWrite` instead of the Task tools:

```bash
export CLAUDE_CODE_ENABLE_TASKS=0
claude
```

The variable decides which tools appear, and it applies only in sessions that have task tracking. When he later rewrites the script for the four Task tools, he can drop the variable and return to the default.